# How to Pilot Unified Claude in Claude Enterprise

Unified Claude combines chat and Claude Cowork, so one conversation can move into agentic work, where Claude runs code or works with files. Some agentic tasks use more tokens than a quick chat. A pilot lets an Owner or Primary Owner on usage-based billing collect real numbers before widening access. It is optional.

1. **Choose a small, representative group.** Include a mix of functions, and include people who have used Cowork together with people who have not.
2. **Decide what you want to learn.** Put the data sources for those questions in place before the pilot starts.
3. **Give the group unified Claude and watch.** Consider two weeks of monitoring usage and gathering feedback.
4. **Try a control on the group.** One candidate is `Efficient mode`, which holds unified Claude to Sonnet and Haiku models and opens new sessions at low effort. It can be applied to specific custom roles or to the whole organization, and it does not affect other products. Another is the effort level: higher effort uses more tokens, and you can set the starting level for new conversations and cap the highest level members may choose.
5. **Read the results.** Compare the same members' spend before and after. Note what they begin handing to Claude and what they say about it. See who nears or reaches a spend limit, how requests for more reach you, and what your control change did.
6. **Expand in waves,** using the pilot's usage to extrapolate numbers for the wider organization.

If your whole organization moves at once, the same data and controls are available, and you read and adjust as you go.